A score of 0.64 rose to 0.98 for the mid tier at low effort in one measured migration of a Claude-powered app. What changed was the prompt: a dated version was cleaned up from transcripts while the chosen model was held frozen. A cheaper pairing of model and effort that failed earlier can thus pass later in an eval-driven cost-reduction search. The rejections handed out by the model × effort walk are valid only for the prompt in use at the time.